**Organization owns the config, workspace attaches to it**

When working out where an external key setting lives in the Claude API, the answer is at the organization level. A workspace connects to the key by attaching to a config that the organization holds. The object that models this organization-scoped CMEK external key config is `BetaExternalKey`, which the beta Get External Key endpoint returns. One consequence of attachment deserves attention: after any workspace references the config, its provider fields are effectively immutable.